**Enabled and disabled states in the Claude API's beta Compliance Settings**

An enabled or disabled state in the Claude API's beta Compliance Settings is represented by one of two objects, told apart by their `type` field.

```json
{"type": "enabled"}
```

```json
{"type": "disabled"}
```

The first is a `BetaComplianceSettingsStateEnabled` object, whose `type` defaults to `enabled`. The second is a `BetaComplianceSettingsStateDisabled` object, for which the default `type` is `disabled`. Either one is a valid value of the type called `BetaComplianceSettingsState`.